PHP applications can work with agents in Claude Managed Agents through Anthropic's PHP SDK, where the support is in beta. When looking for the params to use, a developer searches for names that start with `BetaManagedAgents`. The agents API itself sits two arrows away from the client variable:

```php
$client->beta->agents
```